# Troubleshooting: Claude Tag declined a task because of spend

**Applies to:** Claude Tag in Slack (beta, Team and Enterprise plans).

**Symptom.** Someone tagged @Claude in a Slack channel and the work was blocked.

**Why it happens.** Claude Tag is consumption-based: spend follows usage, not the number of people. When a piece of work would go over a spend limit, Claude Tag declines it. It never silently cuts the work short.

**Find the cause.** Read the alert, which says whether the block came from a limit or from the available balance. If it was a limit, there are two kinds to check:

- The *organization-wide limit*, a hard cap on total Claude Tag spend across all channels. Spend can't go past it.
- A *per-channel limit*, set on one channel on top of the organization-wide cap. A recently created channel has one even if nobody chose it, since new channels inherit a default limit.

**If you are the blocked user.** You can request more from your admin without leaving Slack.

**If you are a Primary Owner or Owner.** Open the usage settings in the admin console, which is where Claude Tag spend is controlled. The same page shows a per-channel spend breakdown, so you can see which channels account for the usage. Admins also receive threshold alerts at 75% and 95% of any limit.

**A common confusion about billing.** Tagging Claude in a channel is billed to the organization. A direct message with Claude in Slack is billed to the user's own Claude account instead.